# Worked example: a resumed session that never got a runner

A platform team runs Claude Code cloud sessions in a self-hosted environment, a public beta feature on Team and Enterprise plans. Their orchestrator calls a `spawn-runner` hook for each spawn request, and the hook passes `--release-idle-session-min 30` to every runner it starts.

**Morning.** A developer finishes a turn and walks away. Thirty idle minutes later the runner releases the session and exits 0, as the flag directs. The session will resume on her next message, though work it hadn't pushed is gone. Had it left processes running, the session could have been held for them.

**Afternoon.** She sends a message, which re-opens the session, and it stays **Queued**. The hook names workloads after `CLAUDE_RUNNER_SESSION_ID`, finds the morning's workload still present, and exits 0 without creating anything. After 10 such requests in a row, the session flips to **Failed**.

**Diagnosis.** The on-call engineer reads the queue counts in the orchestrator's `/healthz` body. He then opens the environment's **Activity** tab on the **Cloud environments** admin page (https://claude.ai/admin-settings/cloud-environments) and expands the failed session. Its spawn error reads:

```
runner did not register within ETA after max attempts
```

That text matches a hook that exits 0 while no runner ever registers, so he changes the workload name to use `CLAUDE_RUNNER_ORDER_ID`.

**Cleanup.** Two other stuck sessions still show **Queued**, and they need no action because each gets its next spawn request on its own. The developer's **Failed** session needs a nudge: either an Owner selects **Retry** to re-request it, or she sends it a new message.